Executing a vouch pipeline means taking the stages one after another, with the budget debited per stage and the `vouch-stage` subagent spawned to do the work. Claim objects can also be passed to `vouch-adversary` for verification, although that call is optional. The component that does all of this in the Vouch plugin, found in the Claude marketplace, is `vouch-run`.